A `no more sessions` entry in an SSH server's log is safe to leave alone, even when it repeats, if it comes from a macOS or Linux device running Claude Desktop that has detected a one-session-per-connection limit. Extra sign-ins on the same host are expected too: two or more whenever the device connects or reconnects for an SSH remote session, plus at least one per terminal tab and at least one per session where `!` commands are used. Both effects follow from `MaxSessions 1` in `sshd_config`.